**Is House Blueprints for Minecraft something Mojang made for Claude? A friend told me it was official.**

Your friend is mistaken. House Blueprints for Minecraft is a plugin listed in the Claude marketplace on claude.com, and its own listing says in capitals: "NOT AN OFFICIAL MINECRAFT PRODUCT. NOT APPROVED BY OR ASSOCIATED WITH MOJANG OR MICROSOFT." What the plugin does is help you plan a build. You tell Claude what you want to make in Minecraft, whether that is a cottage, a castle or a lighthouse, and you get back a plan to build it from.